**Q: Suppose we discover that our agent's memory was poisoned. Do we wipe everything, or is there a cleaner way back?**

A full wipe is one option, and Anthropic's Zero Trust for AI Agents guide says recovery depends on preparation. It recommends versioned memory stores, which enable rollback to known-good states, and quarantine procedures, which isolate suspected content for forensic analysis before it is deleted. Two tasks follow from that. Test your rollback procedures before an incident occurs, and define clear criteria for when purging the full memory is warranted versus when targeted remediation is enough. Whether you wipe everything is then a decision made against those criteria.